A support bot whose system prompt contains a lengthy product manual is a fit for prompt caching on the Claude API. In the beta Rust SDK, the system prompt is passed as an array holding a text block, and that block carries the cache breakpoint. The block type is `TextBlockParam`, and the breakpoint is set with `.cache_control(CacheControl::ephemeral())`.

```rust
use anthropic::types::messages::{
    CacheControl, MessageCreateParams, MessageParam, TextBlockParam,
};

let params = MessageCreateParams::new(
    "claude-opus-5-6",
    [MessageParam::user("How do I reset the device?")],
    16000,
);
let system = TextBlockParam::new(product_manual).cache_control(CacheControl::ephemeral());
let message = client.messages().create(params.system([system])).await?;
```